**An API key stays valid after its GitHub secret is gone**

A credential remains valid even after the GitHub secret that held it has been deleted. Anyone removing the Claude Code GitHub Action who wants an API key fully retired must delete that key in the Claude Console as well. On the GitHub side, the cleanup covers the repository and, for a credential shared across repositories, the organization-level Actions secrets. The secret to delete there is `ANTHROPIC_API_KEY` or `CLAUDE_CODE_OAUTH_TOKEN`, whichever the installation used.